**Code review: a turn cap on a Claude API agent loop in Python**

**Submitted change.** The agent occasionally keeps looking things up and never records an answer. The author added a cap on model calls, with `TURN_CAP` set to 16:

```python
while len(calls) < desk_agent.TURN_CAP:
    ...
```

**Comment 1: the unit is right.** A limit should match the problem it targets: seconds when a user is waiting, calls when loops are the risk, and tokens when replies run long. The failure here is a loop, so counting calls fits.

**Comment 2: the cap needs a partner.** A turn cap is a crude stop, meaning a limit enforced from outside the model. As written, it ends the task mid-lookup and nothing is recorded. Add a last-call message, which is a signal the model can read. The pattern in the Claude Cookbook's latency optimization guide appends it to the results after the 15th call, telling the model that the next call is its last:

```python
while len(calls) < desk_agent.TURN_CAP:
    ...
    if len(calls) == desk_agent.TURN_CAP - 1:
        results = [f"{r}\n\n{desk_agent.TURN_CAP_MESSAGE}" for r in results]
```

With that message in place, the model spends its final call recording its best answer.

**Comment 3: keep both parts.** The message does not replace the cap. Stops and signals work best in combination, because a stop by itself terminates the task with no answer and a signal by itself is no help if a call stalls. When both exist, the model sees the limit coming and answers before the stop needs to fire.